Drill-core datasets are large, and a geology firm's analysis agent on Claude Haiku 4.5 spends many turns loading them before it asks a stronger model for a plan. The developer considers reminding it to ask after the first turn.

That reminder is the nudge for the advisor tool (beta, Messages API, header `advisor-tool-2026-03-01`), where an executor model consults an advisor model that reads the conversation. Its chief timing risk is a premature consult: the call happens before the executor has read the problem or gathered context, and it can displace a better-timed call.

Anthropic tested a nudge at turn 2. Claude Haiku 4.5 called the advisor immediately in 98 percent of nudged attempts. On workloads whose first call normally came at turn 7 or later, the nudge correlated with a 3 to 4 percentage-point drop in task performance. An agent that already calls reliably but late should be nudged after its usual first call.